A library's book-reservation bot on Claude Opus 5.6 (`claude-opus-5-6`) saves each turn to a database. Its storage layer drops any block with no visible text, on the assumption that empty blocks are noise. The reasoning blocks that arrive ahead of a catalog lookup get discarded this way before the next request.

Those blocks have to survive. During tool use with thinking on, the Claude API requires the `thinking` blocks of the last assistant message to be passed back. On Claude 4.7 and later models, `display` defaults to `"omitted"`, so a block's `thinking` field is empty, yet the block still goes back.

The fix is to return the response's entire `content` array, unchanged, as the assistant message, followed by the tool result. In Python, the two messages are:

```python
{"role": "assistant", "content": response.content},
{"role": "user", "content": tool_results},
```